**Multi-host and multi-cluster deployment of a Claude Enterprise MCP tunnel**

Multi-host or multi-cluster deployment means that a single MCP tunnel in Claude Enterprise runs in several places at once. Each cluster or host gets its own install of the tunnel stack, and all of the installs serve the same tunnel. The result is high availability: when one cluster or host stops, the tunnel keeps serving through an install that is still running. All installs together may run at most three tunnel clients, one for each Helm pod or Docker Compose host.